**Q: How large can the messages in a single model call get on a self-hosted Claude Managed Agents server, and when is a higher cap justified?**

By default, one call can hold 64 MiB of messages. The setting is `limits.max_model_request_bytes`, its default is `67108864`, and its environment variable is `CMA_LIMITS__MAX_MODEL_REQUEST_BYTES`.

Going over doesn't end things immediately. The server first drops images and PDFs, and then it summarizes. If the messages still don't fit after both steps, the session ends permanently.

Raise the limit only when you use a model gateway that accepts larger calls. Large sessions alone are not a reason to do it. Should you set any value other than the default, including a lower one, keep it at 1 MiB or more.